Piping Claude's live output straight into a JSON decoder crashes the lyric-drafting plugin of a music notation program on the very first line. The cause is the wire format. With `"stream": true`, the Claude Messages API sends Server-Sent Events over raw HTTP, and each event has two lines: an `event:` line that names it and a `data:` line that holds JSON.

```
event: message_start
data: {"type":"message_start","message":{"id":"msg_...","type":"message",...}}

event: message_stop
data: {"type":"message_stop"}
```

Only the part after `data:` should go to the decoder. Because the JSON's `type` field repeats the name on the `event:` line, the plugin can branch on either one. The first event, `message_start`, wraps a `message` object whose `id` has the form `msg_...` and whose own type is `"type":"message"`. That inner `type` describes the message, while the outer `type` names the event.